**How to secure the MCP servers on your own machine**

A Model Context Protocol (MCP) server that runs locally is a process under your user account. It can inherit your environment variables, read what your account can read, and open outbound connections. These steps narrow that access.

1. **Go through your client's MCP configuration.** You should recognize every server listed. Delete the ones you no longer use. For each one that stays, confirm that its publisher is identifiable and that its version is pinned. A server that needs nothing from your machine should run remotely instead of as a local process.

2. **Isolate third-party servers.** Run them in a container, a sandbox or a virtual machine, not as bare processes.

3. **Restrict files.** Grant specific directories only, and make them read-only where possible. A directory allowlist in configuration is a cooperative boundary that an honest server respects and a malicious one can ignore, so enforcement comes from the isolation in step 2.

4. **Separate credentials.** Give each server its own narrowly scoped token through the per-server configuration in your client. Nothing should be inherited from your shell, and no token should be reused across servers.

5. **Control egress,** meaning outbound network traffic. A server with no network need runs with egress disabled, which for a container takes one flag:

   ```
   --network=none
   ```

   For each server that does need the network, keep a known list of its destinations.

6. **Read the tools.** Skim the tool descriptions of every server, and use a client that prompts you again when a tool definition changes.